**Troubleshooting: authorization problems when testing a Claude Code self-hosted environment**

These entries cover CI jobs that create a self-hosted environment (public beta on Team and Enterprise plans) through `https://api.anthropic.com/v1/code/runners/self-hosted/pools` and dispatch cloud sessions to it with `claude -p`.

**The create call returns `403`.** If the body is a `permission_error` reading `self-hosted runners are disabled by your organization's policy`, the organization hasn't enabled the feature. An Owner must turn on **Allow self-hosted environments**, and the call keeps failing until that happens.

**The request leaves without authorization even though `$ADMIN_TOKEN` is set.** Look at the curl version. The pattern `-H @-` with `<<<"Authorization: Bearer $ADMIN_TOKEN"` passes the header over stdin, which needs curl 7.55 or later. An older curl sends `@-` as a literal header. Upgrade curl and keep the stdin form, because it holds the token out of the argument list, the process list and the build log.

**You ran `claude auth login` on a Mac, and the token isn't in the keychain.** Claude Code normally uses the OS keychain on macOS. When the Keychain can't be written, as is typical over SSH where the login Keychain stays locked, it saves the token to `~/.claude/.credentials.json`. That file is also the location on Linux and Windows.

**The job has an API key, and dispatch doesn't work.** Keys such as `sk-ant-xxxxx` aren't accepted by `claude -p ... --environment` or `claude -p ... --cloud`. Both need a claude.ai OAuth token, obtained by running `claude auth login` interactively on the machine that runs the script.